# Decision guide: handling review results for the Claude Code Migration Kit's dependency map

In `prompts/01-dependency-map.md`, the Claude Code Migration Kit has two reviewers test a script-generated dependency map. Each examines 20 files, half chosen at random from non-overlapping halves of the file list and half chosen adversarially. One takes the largest and most macro-heavy files; the other takes platform-specific variants and generated files, the latter to confirm the script leaves them out. They return dependency rows with file:line evidence instead of a verdict. What happens next depends on the diff between those rows and the map.

**A row disagrees with the map.** Check it against the cited line of code before changing the script. This applies to a missed edge and to an invented edge alike. If the code does not confirm the discrepancy, it does not count.

**The discrepancy is confirmed.** Treat it as a bug in the script, not in the map. Fix the script so it handles the underlying pattern, not merely the files that were caught. Regenerate the entire map, then sample again with fresh reviewers and fresh files.

**One reviewer comes back empty and the other does not.** The round has failed. A clean round requires both reviewers to find nothing in both directions.

**Three rounds have failed, or one category of miss keeps recurring.** Stop, even before the third round in the recurring case, and bring the misses themselves to the human. The prompt says this usually means the dependencies aren't statically discoverable, and that the response is the human's decision, "not another script patch."